**Anthropic managed** labels a card in the Claude Console, and it is the default for the Claude models that require 30-day data retention. A workspace on this card uses Anthropic-managed storage, meaning storage that Anthropic runs. Such a workspace isn't on Enterprise Frontier Safeguards (EFS, in beta), because Anthropic stores encrypted copies of its prompts and responses.